Luca, a QA engineer, installed a Claude Code add-on that gave Claude several new tools and a command-line helper. He wants to know if the rules he wrote about what Claude may run still count for these newcomers.

They do. Claude Code's permission rules cover the tool calls Claude makes, and two uses of a plugin are tool calls: a call to one of the plugin's MCP tools, and a Bash command that runs an executable from the plugin's `bin/` directory. Luca's permission rules apply to both.

The coverage ends where the plugin runs code by itself. The MCP server process behind those tools runs outside the Claude Code sandbox, as do the plugin's hooks, monitors, LSP servers and any processes a mod starts. A mod, which is JavaScript running inside Claude Code, needs its own trust decision, including what it can do to a tool call.